**Q: My team signs in to Claude Desktop with their Google accounts in the app, on Claude Models on Google Cloud (Anthropic managed). If they open a Code session on a server over SSH, how does the server authenticate?**

In Claude Desktop 20.12914.0 or later, the app passes the user's access token to the SSH host and renews it. This applies to in-app Google sign-in when **Google OAuth scopes** is empty or no wider than the default, and no launcher on the host starts the session.

The token lasts an hour. It gives access only to Claude on Google Cloud and to the user's name and email address. Be aware that the SSH user or a root user on the host can get the token, so list only hosts you trust in `sshHostAllowlist`.